**I swapped out `~/.local/bin/claude` for my own wrapper script on my Mac. Will Claude Code's auto-update wipe it out?**

No. On macOS and Linux, the Claude Code native installer normally keeps `~/.local/bin/claude` as a symlink pointing into `~/.local/share/claude/versions/`. Once you put your own script at that path, neither background auto-update nor `claude update` touches it, so your wrapper survives.

There is a catch. Updates still download and land in the `versions/` folder, but the version you actually run is whatever your script launches. If the wrapper starts one fixed version, you stay on that version even after newer ones are installed.